**Q: I was going to use the comps-analysis skill from anthropics/financial-services to value a pre-revenue startup. That's a normal use for it, isn't it?**

A: No, the skill lists pre-revenue startups among the cases it is not ideal for. The other poor fits it names are private companies without comparable public peers, highly diversified conglomerates, distressed or bankrupt companies, and companies with unique business models.

By its own description, comps-analysis, which builds comparable company analyses in spreadsheet form, suits public company valuation for M&A or investment analysis, benchmarking performance against industry peers, and pricing IPOs or funding rounds. It also lists identifying over-valued or under-valued outliers, supporting investment committee presentations and creating sector overview reports.